Cloud account links for user profiles follow a simple layout on Amazon Bedrock and Claude Models on Google Cloud (Google managed). Every AWS account or Google Cloud project that sends requests with user profile IDs, which identify end customers, gets a link. That link goes only to the Anthropic organization that creates the user profiles. The platform's own Claude usage belongs in a separate account or project, and that one doesn't need linking. A platform can't undo a link itself.